Tags can still be in place on a claude.ai project even though an API request for them fails with `404`. The error matches what a deleted project returns from the beta project tag endpoints, but the cause may be different. Some projects in the new projects experience are usable only on devices that people registered as trusted, and an Admin API key has no tie to a device. That restriction is protection with trusted devices.